**Decision guide: does the Demographic and Health Surveys MCP fit the question?**

The Demographic and Health Surveys (DHS) MCP on the Claude marketplace connects AI tools to data from The Demographic and Health Surveys Program. Four checks show whether it suits a given piece of work.

**1. Is the subject covered?** The MCP answers questions on family planning, nutrition, maternal and child health, mortality, and fertility. Its marketplace listing follows these topics with "and more," so a related subject outside the five is not necessarily excluded.

**2. Does the answer need subgroups?** Results can be disaggregated, that is, split into categories, by wealth, residence, age, and sex. A question that compares a mortality result across wealth groups asks for one of these named breakdowns, as does a question that compares a nutrition result by sex.

**3. Does the work require records for individual respondents?** If so, the MCP is the wrong route. It does not expose individual-level survey records. Such records are called microdata, and DHS's existing registration flow continues to govern who can access them. Adding the MCP to Claude does not replace that process.

**4. Must each figure be traceable?** According to the listing, every result carries an appropriate citation that identifies three things: the survey, the country, and the year. An analyst who copies a fertility figure into a report therefore has those three details to record beside it.

A question about group-level figures on a covered topic, with or without one of the four breakdowns, fits the MCP. A project built on respondent-level analysis goes through DHS registration for its microdata.